**Worked example: moving an advisor from the Messages API to Claude Managed Agents**

A team runs a research assistant on the Messages API with the beta advisor tool, which lets the working model consult a second model. Their Python loop calls `client.beta.messages.create(...)` with `betas=["advisor-tool-2026-03-01"]`, declares the advisor in `tools`, and reads `advisor_tool_result` blocks. They now want the same assistant to run as Claude Managed Agents sessions.

**Step 1: relocate the configuration.** Managed Agents sessions support an advisor, but not as a tool definition. The team adds it to the agent's `multiagent` block under the key `advisor`. The placeholder below stands for the chosen advisor model ID.

```json
{
  "multiagent": {
    "advisor": {"type": "enabled", "model": "<advisor model ID>"}
  }
}
```

**Step 2: drop the unsupported settings.** Their old definition set `caching`. The Managed Agents advisor has no such option, and it lacks `max_uses` and `max_tokens` as well, so none of these is carried across.

**Step 3: change how advice is read.** In a Managed Agents session the advice is delivered on the session's event stream in the form of thread events. No `advisor_tool_result` block carries it, so the block-parsing code is replaced with event handling.

**Step 4: leave running conversations alone.** Messages API conversations already in progress keep their advisor definition until they finish. Removing the tool midway would invalidate their thinking blocks, and on Claude Opus 5.6, Claude Sonnet 5.6, Claude Fable 5.2 and Claude Mythos 5.2, where the history-editing check covers every account, the request could return a 400.